**In the Claude Cookbook guide on API cost optimization, "prefix" just means the system prompt, right?**

Not quite: the system prompt is only one part of it. In "Cost Optimization on the Claude API," an agent's prefix is its system prompt together with its tool schema, meaning the definitions of the tools it can call. It is the fixed content already in place before a single user turn is added. For the guide's example, a claims adjuster agent for the fictional Acme Insurance, the prefix covers a system prompt with a roughly 12K-token underwriting manual embedded in it, plus the tool schema. If you size only the system prompt, you leave the tool definitions out of the count.